At least twelve months separate launch from the first possible retirement for Anthropic's verification-only version of Claude Fable 5.2. The release took place on November 9, 2026, and retirement comes not sooner than November 9, 2027. A verified organization scheduling its next model migration can treat that second date as the earliest deadline. The model is Claude Mythos 5.2, whose status reads "Active (verification required)".